# Support reply: "I stopped editing `system`, but nothing is cached"

Thanks for the request samples. You moved your mid-session instructions out of the top-level `system` field and into `role: "system"` entries in `messages`, which is the right use of mid-conversation system messages in the Claude Messages API on `claude-opus-5-6`. None of your requests contains `cache_control`, though, so prompt caching is off. A system message never writes a cache entry by itself. It only avoids disturbing a cached prefix, and your requests have none to protect.

Turn caching on with the top-level automatic caching field or with an explicit breakpoint on a content block. An explicit breakpoint goes on the last block that is identical across requests: the end of `system`, the end of your tool definitions, or a fixed point in the history. The new instruction then comes after it:

```json
[
  {
    "role": "user",
    "content": [
      {
        "type": "text",
        "text": "Review chapter four of the manuscript.",
        "cache_control": { "type": "ephemeral" }
      }
    ]
  },
  { "role": "system", "content": "Use British spelling from now on." }
]
```

Everything up to the breakpoint hashes as before, so the cache hits. This spelling instruction is not turn-scoped, so one turn later it counts as stable history. You can then move the breakpoint beyond it, or let automatic caching do so, and it is read from cache like any other turn.

Your second sample rewrites that instruction in place when the author changes preference. Append another system message instead. An edit or deletion invalidates the cache from that position on, and on models with preserved thinking it also invalidates every later thinking block, which can return a 400 error. Guidance for one reply only should be sent turn-scoped from the start (`clear_at: "next_user_message"`, in beta) and left where it is.